**`ref` in `read_page`**

`ref` is an optional parameter of `read_page`, the browser toolset tool that returns a page's accessibility tree in the Claude Platform's beta Messages API. It is a string, or null, holding an element reference such as `ref_7`, and the tool reads the subtree that starts at that element. If `ref` is omitted, the read begins at the page root.

```json
{ "ref": "ref_7" }
```